How does a developer at a garden-center chain know that the new workspace for her plant-care assistant is really sending data to the company's bucket? Enterprise Frontier Safeguards (EFS), in beta on Claude Platform, has a direct check. She sends the workspace test requests with no sensitive data, then watches the bucket that she chose under **Sealed Safety Data storage**. That setting decides where Anthropic sends prompts, responses, and model reasoning, encrypted in a format that her team can't read. Once the bucket selection takes effect, new objects appear under `slab/` or `safeguards-data/slab/`. She waits 10 minutes after the first one before sending real traffic. The check fails to prove anything when another workspace already sends data to the same bucket, and in that case she asks her Anthropic account team first.